# TypeScript recipe: sorting Compliance API failures into actions

This helper is for a client that calls Claude Platform's Compliance API over plain HTTP. The Anthropic SDK honors the `x-should-retry` header automatically, whereas a generic library that resends every 5xx must be told to stop. The function covers 429 and 5xx responses only.

```typescript
type Action = "resend_unchanged" | "rate_limited" | "stop" | "special_503" | "backoff";

function classify(
  status: number,
  headers: Headers,
  body: any,
  endpoint: { localSession: boolean; securityPosture: boolean },
): Action {
  const code = body?.error?.details?.error_code;
  const noRetry = headers.get("x-should-retry") === "false";

  if (status === 429) {
    return code === "transcript_read_server_busy" ? "resend_unchanged" : "rate_limited";
  }
  if (status === 500) return noRetry ? "stop" : "backoff";
  if (status === 503) {
    if (code === "deletion_not_run" && noRetry) return "special_503";
    if (code === "organization_data_location_unknown") return "special_503";
    if (endpoint.securityPosture || endpoint.localSession) return "special_503";
  }
  return [502, 503, 504, 529].includes(status) ? "backoff" : "stop";
}
```

**The 429 branch** reads the error code. The busy-server response has the same status and `rate_limit_error` type as a rate limit but signals no exhausted budget. Its message today reads "Too many large session transcripts are being read at once. This is not a limit on your organization. Retry this request after the number of seconds in the retry-after header." That wording might change, so the code never compares it.

**The 500 branch** stops on `x-should-retry: false`, because such a failure is deterministic and repeats identically. Other 500s are transient.

**`backoff`** means exponential backoff: 1 second, doubled each time, capped at 60 seconds.

**`special_503`** holds the exceptions to that pattern. A Security posture 503 can keep recurring for one organization. Only a small set of local session 503s are exceptions, namely those tied to an organization's settings or encryption key, so that handler must inspect the response further.